Suppose a planning chat with Claude Opus 4.6 on Amazon Bedrock needs to be summarized. A request to InvokeModel on the `bedrock-runtime` endpoint can ask for that with `compaction={"type": "summarize"}`, sent together with the beta `compact-2026-09-04`. This beta feature is called compaction on demand.

```python
from anthropic import AnthropicBedrock

response = AnthropicBedrock(aws_region="us-west-2").beta.messages.create(
    model="global.anthropic.claude-opus-4-6-v1",
    max_tokens=16000,
    betas=["compact-2026-09-04"],
    messages=[
        {"role": "user", "content": "Outline a three-day conference."},
        {"role": "assistant", "content": "Keynotes, workshops, then panels."},
        {"role": "user", "content": "Now propose workshop topics."},
    ],
    compaction={"type": "summarize"},
)
print(response.stop_reason)
```

The newest Anthropic Python SDK defaults to API version `2026-10-21`, which can cause a 400 error on Bedrock for models numbered 4.6 or lower, so stay on `"anthropic[bedrock]<2"`.